**`anthropic-workspace-id` on Claude Platform on AWS**

`anthropic-workspace-id` is the header that identifies the workspace in the Claude Platform on AWS example for Stream Events, the beta Managed Agents endpoint that streams a session's events. The endpoint lists it as an optional string header. In the AWS curl call its value comes from the `ANTHROPIC_AWS_WORKSPACE_ID` shell variable:

```bash
-H "anthropic-workspace-id: $ANTHROPIC_AWS_WORKSPACE_ID"
```